One rate limit group for a Claude workspace might show `requests_per_minute` at an overridden 1000 next to `output_tokens_per_minute` at the organization's 800000. That mix is what the Rate Limits API (Admin API) returns in an entry's `limits[]` when the workspace list endpoint is called with `include_inherited=true`. Each limiter type gets exactly one item, where a stored workspace override takes precedence and the organization's value fills in otherwise. The types covered are all those the organization has a value for on the group, along with any the workspace overrides.